Lighter, basic browser tasks have their own option in the Claude marketplace plugin that connects a coding agent to a live Chrome browser. The option is called slim mode. It belongs to Chrome DevTools MCP, listed under the title Chrome DevTools, a plugin whose broader abilities include performance traces, Lighthouse audits, network inspection and JavaScript execution in the page context.